**Q: My Claude API call still sets `temperature` and `top_p`. After I switched to Claude Opus 4.8 it fails with a 400. Did the allowed range change?**

The range isn't the problem. The sampling parameters `temperature`, `top_p` and `top_k` are removed on Claude Opus 5.6, Claude Sonnet 5.6, Claude Opus 5.5, Claude Opus 5, Fable 5, 5.1 and 5.2, Opus 4.8 and Opus 4.7. Including any one of them in a request to these models produces a 400, so delete the fields from your request rather than tuning their values.

There is one narrow exception: Claude Sonnet 5.6 can accept a default value on API versions before `2026-10-21`. On API version `2026-10-21` itself, any `temperature`, `top_p` or `top_k` is rejected for every model.